Halfway through a long refactoring session in Claude Code, Adaeze sees a safeguard flag a message, and another model takes over right away. Her colleague hits a similar flag, but his turn simply ends. They want to know why the outcomes differ.

The difference is the fallback model, the one that Claude Code switches to when a safeguard flags a message. Claude Code 2.1.361 (January 6, 2027) changed the handling: in most cases it switches to the fallback model at once, instead of first asking the same model again. Without a fallback, the turn ends.

Adaeze's session had a fallback to switch to, and her colleague's had none. The immediate switch was reported for most cases, so it won't happen on every flagged message.